`items.auto_raise.reverts_to` in the Anthropic Terraform provider's `anthropic_effective_spend_limits` data source describes what happens when an automatic raise is reverted. It has two variants. With `amount`, the revert restores the per-user limit the member had before the raise, given as a non-negative integer decimal string in the minor unit of the limit's `currency`. With `inherited`, the revert removes the limit so that an inherited one applies again.

```hcl
data "anthropic_effective_spend_limits" "all" {}

output "reverts" {
  value = [for row in data.anthropic_effective_spend_limits.all.items : try(row.auto_raise.reverts_to, null)]
}
```